An edge case in an eval is an unusual input that production still sends, such as a scanned report. Claude Academy's Introduction to Evals course advises stratifying edge cases, which means giving each kind about the same share of the test set that it has in production. If scanned reports are 5% of what arrives, they should make up about 5% of the set.